**Portfolio and status tools in the Asana connector**

`get_portfolio`, `get_portfolios` and `get_items_for_portfolio` are the portfolio tools listed for the Asana connector for Claude, which links Claude to Asana for coordinating tasks, projects and goals. The first two names differ only in the plural ending, and the third refers to a portfolio's items. A status tool, `get_status_overview`, is listed for the connector as well. Each of these four names begins with `get_`.